`keep` is the verdict in Anthropic's single-agent-loop-kit for a subagent that retains a full handoff instead of being called as a tool. For such a row, step 4 of the kit's skill says to leave the subagent alone. It adds one requirement: when control comes back, the main agent must be told what happened, so that the rest of the conversation has that context.